Grace manages Okta for a biotech startup. A colleague at another company sent her the callback address that they use for terminal logins, but theirs has no port number, and she isn't sure it fits her setup.

Okta also matches the port, so the redirect URI for Claude Code in the terminal must include one. For such providers, the form is:

```
http://127.0.0.1:53180/gateway-sign-in/callback
```

Grace replaces `53180` with the **Redirect port** that her organization set in the Enterprise Admin Console. She also checks **Redirect host**: if it is `localhost`, the URI uses `localhost` in place of `127.0.0.1`.

She adds the result to the Okta application registered for the same sign-in in Claude Desktop and keeps the existing URI too. This registration applies to identity provider sign-in to a gateway or an Amazon Bedrock proxy, and to in-app Workforce Identity sign-in.